**Troubleshooting: matching `update` calls to HTTP requests for plugins (Anthropic TypeScript SDK)**

*Symptom.* A test double or request log for the beta plugin methods under `client.beta.organization` expects a different HTTP method or path than the one an `update` call produces.

*Cause.* In the Anthropic TypeScript SDK, the `update` methods for plugins, plugin marketplaces and plugin installation settings all send POST. The path is what distinguishes them from each other and from `create`.

*What to check for plugins.* Both `plugins.create({ ...params })` and `plugins.update(pluginID, { ...params })` are POST requests returning `BetaPlugin`, where `{ ...params }` is the parameters object. Creation goes to /v1/organizations/plugins, and an update goes to /v1/organizations/plugins/{plugin_id}. A GET on that longer path is `plugins.retrieve(pluginID, { ...params })`, which returns `BetaPlugin` as well.

*What to check for marketplaces.* The path /v1/organizations/plugin_marketplaces/{marketplace_id} serves `pluginMarketplaces.update(marketplaceID, { ...params })` with POST and `pluginMarketplaces.retrieve(marketplaceID, { ...params })` with GET. Each returns `BetaPluginMarketplace`. A GET without the ID is `pluginMarketplaces.list({ ...params })`, which returns `BetaPluginMarketplacesPageCursor`.

*What to check for installation settings.* The update is `plugins.installationSettings.update(target, { ...params })`, a POST to /v1/organizations/plugins/{plugin_id}/installation_settings/{target} that returns `BetaPluginInstallationSetting`. If the plugin ID was passed first, replace it with the target. The same applies to `remove(target, { ...params })`, a DELETE on that path returning `BetaDeletedPluginInstallationSetting`. To read the settings back, call `list(pluginID, { ...params })`, which does take the plugin ID. It sends GET /v1/organizations/plugins/{plugin_id}/installation_settings and returns `BetaPluginInstallationSettingsPageCursor`.